**I already run `/code-review` in Claude Code before every merge. Isn't the "ultra" version just the same review running somewhere else?**

The location is only one of three differences. Ultrareview, the research preview you start with `/code-review ultra`, improves on a local `/code-review` in these ways:

- **Higher signal.** Each finding it reports has been independently reproduced and verified, so the results concentrate on real bugs rather than style suggestions.
- **Broader coverage.** A larger fleet of reviewer agents works through the change in parallel, which turns up issues that a local review can miss.
- **No local resource use.** The whole review takes place in a cloud sandbox, so your terminal remains free for other work in the meantime.

Because it runs on Anthropic's infrastructure, ultrareview needs a claude.ai sign-in.